**An on-call assistant that looks up incident notes as they are written**

During an outage, engineers add notes by the minute, and nobody knows in advance what the on-call responder will ask. Content this dynamic calls for a search that runs in real time, on a query Claude supplies. The lookup should trim its output to the best matches, since dumping hundreds of notes risks overflowing the context, and it should report clearly when the search fails. In the Claude API this design is tool-based search, known as Method 1: a custom tool whose `tool_result` contains citable `search_result` blocks.